An app that holds every engagement's draft in one shared object, or that waits until the user is already interacting before it subscribes to events, commits a mistake that Zoom Contact Center developers are told to avoid. Agents can switch between active engagements while the app instance may stay alive. Both mistakes appear under "Failure Modes To Avoid" in the Contact Center lifecycle guide of the partner-built Zoom plugin for Claude.